**Support desk FAQ: unlinking customers in the Claude Console**

These answers are for staff who manage Linked billing customers. Linked billing belongs to Claude Platform OAuth, which is in beta. A customer appears as a user profile in your organization, and a connection ties that profile to the customer's Claude organization.

*We run a production app and a test app. How do I disconnect a customer from only one?*
Open that app's **Overview** tab, find the customer under **Linked customers**, and choose **Unlink** in the row menu. The connection to that app ends, and no other app is affected.

*What does Unlink on the User profiles page do?*
It reaches further. The control sits in a profile's row menu and at the top right of the profile's page, and it ends the profile's connections to all of your apps, including test apps. Only members with the Admin role see it there.

*Will the customer hear about it from Anthropic?*
Not when you unlink in the Console. Anthropic emails the customer's Admin and Billing members only for back-end unlinks, through `auth.claude.com` or the Claude API. Even that email isn't guaranteed to be sent or delivered, so send your own message whenever you unlink someone.

*Did I delete the customer's record?*
No. The profile remains and shows **Unlinked**. What stops working is the connection's OAuth tokens, which your engineers can remove from the secret store.

*The customer wants to come back. Should I create a fresh profile?*
Reuse the existing one. Send the customer to approve again with the same user profile. Because the connection has already ended, there is nothing to unlink, and a second profile would split their usage history.